At a construction software vendor, an onboarding bot can list workspaces and read channels through the Claude Tag API, yet its attempts to change a setting return `403`. The developer suspects the key and prepares to request a new one. The code in `error.details.error_code` is `claude_tag_writes_not_enabled`, with this message:

```text
changes through the Claude Tag API are not enabled for this organization
```

The limit described here belongs to the organization: it can only read through this API. A key that lacks a scope produces a different code, `api_key_scope_missing`. For `claude_tag_writes_not_enabled`, the step to take is asking the Anthropic account team what the organization can change.

The Claude Tag API is in beta, uses the header `anthropic-beta: experimental-claude-tag-2026-10-21`, and is open to Claude Enterprise organizations only.